Marisol supports a team of twelve analysts who share one Linux server over a slow link. One analyst has already connected Claude to the server, so she expects the other eleven to reuse whatever was copied there.

She should plan for more traffic than that. The team uses Claude Desktop on third-party (3P) from the offline installer, and for an SSH remote session Claude Desktop uploads two programs to the Linux host over the SSH connection. The remote server is about 3 MB, and the Claude Code engine is about 100 MB. An upload happens for each user account on a host and for each Claude Desktop version.

Because each of her analysts has a separate account on the server, Marisol can expect twelve uploads of both programs. When she distributes a new Claude Desktop version, she can expect another round for each account.